**`actor` types and their identifiers on Claude Platform**

A flagged message's `actor`, the sender returned by the beta Safety Cases API, takes these forms on Claude Platform:

| Type | Fields | Sender |
| --- | --- | --- |
| `user_actor` | `user_id`, `email_address` | A personal key or a user's sign-in |
| `api_actor` | `api_key_id` | A workspace key |
| `service_account_actor` | `service_account_id` | A service account |

A `user_actor` points to an account, which may not be the prompt's author. Its `email_address` is always `null` when the organization has no parent organization, and it can be `null` elsewhere too.